Who determines the amount of thinking is what separates Claude's two thinking modes. When a developer sets it manually with `budget_tokens`, as on earlier Claude models, the mode is called extended thinking. When the model makes the choice and the developer influences it through the effort parameter, as on Claude Mythos 5.1, the mode is called adaptive thinking.